**Q: We've already committed a cloud budget. Can a Claude reseller work with that, and on which platform?**

Partners in Anthropic's reseller program for the Claude Partner Network can resell Claude on Amazon Bedrock, and they can allow customers to use their committed cloud spend. Anthropic describes this benefit under the heading "unified architecture," which also says that partners can build with the architecture that works best for them. Amazon Bedrock is the platform Anthropic named for resale by partners. Separately from the reseller program, businesses can still buy Claude directly from Anthropic or through Amazon Bedrock, Google Cloud and Microsoft Foundry.